Why would the first result a tool returns be numbered 1 in a citation instead of 0? In the Claude Messages API, that happens when a `search_result` block appeared earlier in the request, for example pre-fetched content in the opening user message. That earlier block took position 0. Numbering runs through the request in order and includes every `search_result` block, whether it sits at the top level of a user message or inside a `tool_result`. The citation field that reports this running position is `search_result_index`.